Keeping code review in step with the pace of AI agents calls for three practices, in Anthropic's recommendation: sort code into tiers by its risk, run review agents that are narrow and independent, and reserve human reviewers for what matters most. This advice appears under the heading "Review at agent speed" on the page for the Anthropic webinar "How Anthropic secures its agents."